A plant manager wants shorter outages and assumes the answer is faster wrench work: more spare parts on the shelf, more hands on each job. Before spending on that, he asks where the time in a breakdown actually goes.

The evidence-sources reference of the breakdown-diagnosis skill in Anthropic's Claude for Manufacturing plugin offers a different view. It says the largest component of MTTR (mean time to repair) is usually not the repair. The larger share is usually the diagnosis, meaning the work of figuring out what is actually wrong. The reference adds that every minute spent on diagnosis is a minute the plant is not producing. The skill addresses that stretch of time by bringing together the evidence a technician has available but no time to assemble: close-out notes, the sensor window, maintenance history, photos and the manufacturer's manual.